While waiting for a Compliance Access Key, a developer at a sporting-goods distributor wants realistic mock data to test a reader for Claude Code transcripts.

The fixtures should mirror `GET /v1/compliance/apps/sessions/local/{session_id}/messages` in the Compliance API (Claude Enterprise only). Each message has a `role` of `user` or `assistant`, a `model`, a `provenance` and a `content` array. Three block types occur: `text` (`text`, `truncated`), `tool_use` (`id`, `name`, `input`, `truncated`) and `tool_result` (`tool_use_id`, `name`, `is_error`, `truncated`, and a `content` array of `text` entries). The `input` field is a JSON-encoded string. Any other block type arrives as a `[<block type> content not shown]` placeholder, so one fixture should include `[image content not shown]`.

```json
{
  "type": "tool_result",
  "tool_use_id": "toolu_01AbCdEfGhIjKlMnOpQrSt",
  "name": "Read",
  "is_error": false,
  "content": [{"type": "text", "text": "def test_login_expiry():\n    ..."}],
  "truncated": false
}
```